**With a session store attached in the Agent SDK, what's the difference between resuming and continuing? Which session gets picked up?**

In both cases the Claude Agent SDK asks your `SessionStore` for a transcript before it spawns the Claude Code subprocess. What differs is the session it asks for:

- `resume`, in TypeScript and Python, asks for the session whose ID you passed.
- `continue: true` in TypeScript or `continue_conversation=True` in Python asks for the store's newest session.

```python
options = ClaudeAgentOptions(session_store=store, resume=session_id)
```

Here `store` is your adapter and `session_id` comes from an earlier run's result message. Use `resume` when you need a specific conversation, and the continue option when the newest one in the store is what you want. If the store has nothing for the session, the SDK runs under your real config directory instead.